**Q: Brand new to Claude here. I have a procedure PDF on my desktop that I want turned into a flowchart, but I can't work out how to get it into the chat. Where's the upload?**

There are two ways to upload a file to Claude. The first is the (+) button in the chat bar: click it and browse through your files to pick the PDF. The second is drag and drop: pull the file from your desktop and release it in the chat box area. Either route gives Claude the procedure document it needs, and you can then describe the flowchart you want in your message.